An admin who wants to stop outside Claude accounts from connecting services such as Gmail or Slack with company email addresses needs the right plan, role and domain status. The organization must be on the Claude Enterprise plan and have one or more verified domains. The admin must be a Primary Owner, an Owner, or hold a custom role with Identity & Access set to Manage. Once those conditions are met, the admin can enable "Restrict verified-domain connectors to your enterprise."